**Briefing: What to Expect from a claude-automation-recommender Report**

*Purpose.* The claude-automation-recommender skill ships in the claude-code-setup plugin of Anthropic's anthropics/claude-plugins-official repository. It applies when someone wants to know which Claude Code features to use, is setting up Claude Code for a project for the first time, hopes to optimize an existing setup or improve workflows, or directly requests automation recommendations. The plugin's README gives sample prompts:

```
"recommend automations for this project"
"help me set up Claude Code"
"what hooks should I use?"
```

*Volume.* The skill's output guidelines limit a general report to the top 1-2 most valuable automations in each category, under the instruction "Don't overwhelm". A narrower request changes the count. The third prompt above names a single type, hooks, which are automatic actions on tool events. In that case Claude is told to cover only that type and to widen the list to 3-5 recommendations.

*Sourcing.* Reference files bundled with the skill hold common patterns, but they are not meant to be the limit. Claude is instructed to go beyond them and use web search to find recommendations that fit the particular tools, frameworks and libraries in the codebase.

*Closing.* Every report is supposed to end by telling the user that more recommendations can be requested for any specific category.

*Boundary.* The report consists of advice alone. No files are created or modified, and putting a recommendation in place is left to the user or to a separate request for Claude's help.